A contracts manager has a finished services agreement and asks what to type to start sending it out, and whether the tool's involvement counts as legal sign-off. In Anthropic's Legal Productivity Plugin, the signature-request skill is invoked like this:

```
/signature-request $ARGUMENTS
```

The argument hint is `"<document or contract to send>"`, so the manager follows the command with the agreement to be signed.

On the second question, the skill carries an explicit notice: "This command assists with legal workflows but does not provide legal advice. Verify documents are in final form before sending for signature." Running the command therefore does not amount to legal advice on the agreement. The manager should confirm that the version in hand is the final one before it goes to any signer.